Claude Mobile shows tasks that a user started at their desk, in the new Claude experience that merges Claude Cowork and chat. From the phone, the user can see how a task is going, answer questions from Claude, and redirect the work from anywhere. A task can also begin on the phone, and Claude keeps working on it in the cloud. Tasks that use files or apps on the user's computer need Claude Desktop open.